An IT administrator knows the inspection export stopped running weeks ago. She asks whether reports will quietly leave it out, so that readers never learn anything is missing.

Under the Claude for Manufacturing artifact style guide, they should not. The freshness banner, a table of data sources that opens every page built on exports, gives a stale or missing source a `--critical` or `--warn` pill (a small status stamp) and lists it first. The guide's own example row:

```html
<tr>
  <td>Inspection export</td>
  <td class="num">Aug 14</td>
  <td class="num">Aug 1–14</td>
  <td><span class="status status--critical">19 days stale</span></td>
</tr>
```

The banner is never to be rendered empty. If an export could not be read at all, the guide says it appears as "a row with a status, not an omission."